The `/deadlines` skill in the legal-clinic plugin (Anthropic's claude-for-legal repository) loads two files. One holds the clinic's settings: jurisdiction, practice areas, deadline warning days and supervising attorneys. The other is the ledger, the file where deadline entries are stored.

```
~/.claude/plugins/config/claude-for-legal/legal-clinic/CLAUDE.md
~/.claude/plugins/config/claude-for-legal/legal-clinic/deadlines.yaml
```

`CLAUDE.md` supplies the settings, and `deadlines.yaml` is the ledger that new deadlines are written to.